Shipping an update to a plugin that already exists in a Claude Enterprise organization means uploading a new version, which the Plugins API does with `POST /v1/organizations/plugins/{plugin_id}/versions`. To look back over the plugin's history, send `GET` to that path instead. Details of one version come from `GET /v1/organizations/plugins/{plugin_id}/versions/{version}`, and a reviewer who wants the actual files calls `GET /v1/organizations/plugins/{plugin_id}/versions/{version}/content`. These four calls form the plugin versions resource.